Cache reads dropped from 1,370 to 0 in a Claude Sonnet 4.6 conversation when its thinking budget went from 4,000 to 8,000. The breakpoint was in the first message. An opening request at 4,000 had written 1,370, the next at the same budget read all of it, and the third had to write 1,370 once more. On Claude Platform, cached messages miss after such a change, and cached tools and system prompts may also miss. The cause is a new value for extended thinking's `budget_tokens`.